An accountant's invoice script quits whenever the agent goes quiet, sometimes before any answer appears. The developer maintaining it treated every pause as the end.

In Claude Managed Agents, a `session.status_idle` event doesn't always mean the work is finished. When `stop_reason.type` is `requires_action`, the agent is waiting on a custom tool, one the developer's code runs, and `stop_reason.event_ids` lists the IDs of the pending `agent.custom_tool_use` events. On any other stop reason, such as `end_turn` or `retries_exhausted`, the loop should exit, as in the Claude Cookbook's Python pattern. Inside the loop over streamed events:

```python
if event.type == "agent.custom_tool_use":
    pending_tool_calls[event.id] = event
elif event.type == "session.status_idle":
    if event.stop_reason.type != "requires_action":
        done = True
        break
    for event_id in event.stop_reason.event_ids:
        call = pending_tool_calls.pop(event_id)
```

`pending_tool_calls` is a dict that starts empty. The script runs each `call` and sends back a `user.custom_tool_result`.